**I saw a result event for a subagent's tool call before the call's own event arrived. Should I still run it?**

No. With async tools in Claude Managed Agents, the server can close a call and write an error result for it. For a subagent's call, a copy of that result usually reaches the primary thread's stream, sometimes ahead of the call's event. Don't start a call that already has a result, or one whose thread has terminated (track `session.thread_status_terminated`).

A close doesn't stop work that has already begun: your own code keeps running. Record the IDs of calls that have results and check them before each step that can't be undone. On a self-hosted worker, don't rely on the close to prevent the action, because the worker can still run a closed call.